**Teaching a plugin your company's vocabulary**

At a furniture retailer, support lead Tomasz keeps explaining the same things to Claude: what the internal abbreviations mean, which team owns delivery complaints, and how a refund moves through approval. He wants to write this down once.

Anthropic's knowledge-work-plugins README calls the fix adding company context. You drop your terminology, org structure and processes into a plugin's skill files so that Claude understands your organization. Skills are the part of a plugin that encodes domain expertise, best practices and step-by-step workflows, and they live in the plugin's `skills/` folder. Claude draws on them automatically when they are relevant, unlike commands, which a person triggers explicitly.

For Tomasz, that means opening the skill files of the `customer-support` plugin and adding the abbreviations, the team ownership and the refund process. No code is needed, since plugin components are markdown and JSON files.